Nuisance callers keep reaching a logistics firm, and its telecom engineer wants an internal tool for maintaining company-wide rules that turn such calls away. In Zoom Phone these are an account's inbound block rules, part of the Inbound Blocked List APIs. Their granular OAuth scopes (permission strings per API endpoint) appear in `skills/oauth/references/granular-scopes.md` in the partner-built Zoom plugin of anthropics/knowledge-work-plugins.

Adding, updating and deleting a rule use the `inbound_block_rule` resource, while listing uses `list_inbound_block_rules`:

```
phone:write:inbound_block_rule:admin
phone:update:inbound_block_rule:admin
phone:delete:inbound_block_rule:admin
phone:read:list_inbound_block_rules:admin
```

In order, those four lines cover add, update, delete and list. Each also has a `:master` variant, such as `phone:read:list_inbound_block_rules:master`. The account-level scopes are listed only with `:admin` and `:master`, with no unsuffixed form, so the engineer writes one of the two suffixes on every scope that the tool requests.